`client.beta.agents.archive` archives a Claude Managed Agents agent through the Ruby SDK's beta namespace. The call is passed the agent's ID, the `id` that `client.beta.agents.create` returned when the agent was made. The object it returns has an `archived_at` timestamp, which can be formatted with `.iso8601` for output.

```ruby
archived = client.beta.agents.archive(agent.id)
puts "Archived at: #{archived.archived_at.iso8601}"
```